Pass, warn, and fail are the three possible outcomes when Claude inspects a third-party skill or plugin that someone has just uploaded or edited in an Enterprise organization. Claude examines what the item contains, searches for indications that it behaves maliciously, and assigns exactly one of those outcomes. This review process is skill and plugin scanning.